**Q: Just checking before I write any delete code against Anthropic's Compliance API: removing a chat also removes its messages and files, and there's no getting it back?**

Correct. `DELETE /v1/compliance/apps/chats/{claude_chat_id}` permanently deletes the chat together with all of its associated messages and files. Anthropic's reference calls it a destructive operation that cannot be undone.

To read a chat instead, use the messages endpoint, which retrieves the message history and file metadata for that specific chat:

```
GET    /v1/compliance/apps/chats/{claude_chat_id}/messages
DELETE /v1/compliance/apps/chats/{claude_chat_id}
```

Both routes identify the chat with `{claude_chat_id}`.